# Troubleshooting: an old chat or task wasn't deleted in Claude Desktop on 3P

**Symptom:** `chatSessionRetentionDays` or `taskSessionRetentionDays`, the keys that delete idle chats and tasks after a set number of days, is configured for Claude Desktop on third-party (3P), yet a session older than the period is still on the device.

**The session's project is still in use.** On 20.10192.0 or later, a project's chats and tasks wait until the whole project has gone unused for the period. A message in any of them, opening one or the project's page, editing the name, instructions, or folders, adding or removing a file in the app, or a scheduled task's run all count. Rule out Code sessions and file changes made by other programs, because those aren't project use.

**A scheduled task in the project is on.** That keeps the project's chats and tasks, unless `scheduledTasksEnabled` is `false`.

**A reminder is set.** When the user has set a reminder on one of the project's threads, the chats and tasks stay until the period has passed after the reminder's time. On 20.12914.0 or later, a reminder that Claude set in one of the project's tasks has the same effect.

**The session left its project.** Taking a chat or task out of a project, or deleting the project, starts a new period for it.

**The session was busy.** Deletion runs in the background and removes whole sessions. One that is running or open on screen is passed over until a later pass.

**The device lost its configuration server.** If the device receives its configuration from a server, idle-session deletion stops shortly after contact with that server is lost.